**Q: One service of ours routes tickets with Claude Haiku 5.5, another runs on Claude Sonnet 5. Do they need separate advisor allowlists?**

A single list covers both. In the advisor tool (beta), where an executor model handles the task and consults an advisor model for guidance, these two executors accept the same fifteen advisors: Mythos and Fable 5.2, 5.1 and 5; Opus 5.6, 5.5, 5, 4.8 and 4.7; Sonnet 5.6, 5.5 and 5; and Haiku 5.5 (`claude-haiku-5-5`).

Haiku 5.5 is aimed at high-volume, latency-sensitive tasks such as classification, extraction and routing, yet it's also a valid advisor for a Sonnet 5 executor. Keep Claude Opus 4.6 and Claude Sonnet 4.6 out of the allowlist: neither executor accepts them, and the API responds with a `400 invalid_request_error`.